A roster paired with `workflows: {"type": "disabled"}` is the Claude Managed Agents (beta) setup for an agent that answers one question at a time but delegates the question's reading to copies of itself. Workflows, background programs that run many agents, must be switched off explicitly because they default to enabled. A team of helpers or specialists that a user asks for is a different case and keeps workflows on, unless the user declined them or wants cost kept down. Python, on the `multiagent_20261001` type (not on Amazon Bedrock):

```python
multiagent={"type": "multiagent_20261001",
            "subagents": {"type": "enabled", "predefined_agents": [...]},
            "workflows": {"type": "disabled"}}
```